Ketryx is one of the listings in the Claude marketplace on claude.com. Its one-line description reads "Search and explore regulated software lifecycle data," and the listing page carries an "Add to Claude" link for adding it to Claude. The same page describes Ketryx MCP as a way for AI tools to reach a user's unified compliance data directly.